Once a session has been idle for the `--max-idle` duration, `ant beta:worker run` exits and `ant beta:worker poll` proceeds to the next work item. This `ant` CLI flag for self-hosted Claude Managed Agents (beta) defaults to `60s`, and `0` turns the timeout off. Idle time with a `requires_action` stop reason is excluded from the count. A poller running an `--on-work` script ignores the flag, so put it on the `run` command that the script starts:

```bash
ant beta:worker run --max-idle 0
```